**Bringing a client list into itinovo without duplicates**

When an agency has its clients in a spreadsheet, a CSV or an export from another CRM, that list can be brought into itinovo, the travel-industry CRM, by talking to Claude. Names, countries and phone numbers are cleaned, and any client who already exists in itinovo is updated rather than entered twice. The skill that does this in the itinovo CRM plugin is called import-clients.